**Linked accounts** in Anthropic's Verification Portal at `portal.anthropic.com` is where the link for an AWS account or Google Cloud project begins. An admin or owner of the organization that creates the platform's user profiles (records identifying end customers) starts it. An organization on Claude Platform on AWS reaches the portal differently: sign in to the Claude Console from AWS with the **Admin** role, then click **Open Verification Portal** on the Grants or Programs page. An AWS account that wants Enterprise Frontier Safeguards or zero data retention starts its link from AWS instead.